The storefront-mcp-server test suite in `anthropics/commerce-agents` lives in the server's `tests` directory and runs under pytest:

```bash
pytest shopping-agent/managed-agents/storefront-mcp-server/tests
```

The tests connect to the server over an in-memory MCP session. Through that session they exercise the storefront tools that the server offers to a hosted shopping agent, both the reads such as `search_products` and the writes such as `add_to_cart`.